**Can't I just trust what the Compliance API tells me about the transparency log? It's Anthropic's own endpoint.**

No. The transparency log (in beta) is the signed, append-only record of your organization's Access Transparency events, and you verify it on your own infrastructure. Treat everything the Compliance API returns as untrusted until it checks out against two values that you hold yourself.

The first is the origin, the log's fixed name, which you derive from your organization UUID:

```text
axt.anthropic.com/<your organization UUID>
```

The second is the checkpoint you saved on your last run. A checkpoint is a short signed statement that commits to every log entry so far through a Merkle tree hash. Keeping one lets you demand proof that the entries it covered are still there, unchanged.